An on-call operator, Ingrid, gets paged when a Python service built on Claude fails. To learn how the underlying process ended, she has been scraping numbers out of stack traces with a regular expression, and it also trips on failures where no process died at all.

The Python Agent SDK separates these cases by exception type. `ProcessError` signals a failed process and exposes its exit code directly as `e.exit_code`. `CLIJSONDecodeError` signals a failure to parse the response. With one clause for each, Ingrid can drop the scraping. If she also catches `ResultError` (Python Agent SDK 0.2.140 or later), that clause must come before `ProcessError`, because `ResultError` subclasses it.

```python
import asyncio
from claude_agent_sdk import query, ProcessError, CLIJSONDecodeError

async def main():
    try:
        async for message in query(prompt="Hello"):
            print(message)
    except ProcessError as e:
        print(f"Process failed with exit code: {e.exit_code}")
    except CLIJSONDecodeError as e:
        print(f"Failed to parse response: {e}")

asyncio.run(main())
```